**Admin API steps for customer-owned storage, reused for a customer's bucket**

The Admin API steps for customer-owned storage also cover a bucket that your customer holds with Enterprise Frontier Safeguards (EFS) on Claude Platform. The calls are the same, with customer-specific settings such as the customer's user profile ID. Authenticate them with a credential meant for those storage requests, following the Amazon S3 or the Cloud Storage authentication instructions as the bucket requires. The credential for customer onboarding calls is the wrong one here.